Two things puzzle Owen, an operations analyst. His per-person numbers for Claude in Slack add up to less than the overall figure, and the IDs match nobody in his claude.ai user list. He is grouping the legacy Claude Enterprise endpoint `GET /v1/organizations/analytics/usage_report` (API key with `read:analytics`) by `claude_tag_user_id`.

That field holds a Slack user ID such as `U0123ABCDEF`, not a claude.ai user ID, so he must join against Slack IDs. It is null for usage that is not Claude Tag (Claude in Slack) and for Claude Tag usage not attributed to a single user, such as `monitoring` and `proactive` usage that Claude initiated. Per-user rows can therefore sum to less than the Claude Tag total. The field cannot be combined with `group_by[]=rbac_group_id` or the `rbac_group_ids[]` filter. New integrations should use `GET /v1/organizations/analytics/usage`.